**Can Claude Managed Agents run tools on my own machine?**

*My understanding is that "managed" means everything has to execute in Anthropic's container, full stop. We already operate worker machines and would like the tools to run there. Does that rule the product out for us?*

No, that understanding misses an option. Claude Managed Agents supports a `self_hosted` environment, and with it the agent's tools execute on your own worker. The usual arrangement is a sandboxed container that Anthropic provisions for each session (each run of the agent), and `self_hosted` replaces that container as the place where tools run. What moves is tool execution: the agent loop is still run by Anthropic. The choice belongs to the environment config, which is separate from the agent config holding tools, skills, model and system prompt.